**I was told MCP has no built-in authorization and that everyone has to roll their own. True?**

That's mistaken. The core Model Context Protocol (MCP) specification includes an authorization framework, and it is built on OAuth 2.0. The framework is designed around the common case: a user interactively grants an MCP client permission to access an MCP server on the user's behalf.

So if your scenario is a person connecting a client application to a server and approving that access themselves, the core specification already handles it. Deployments that don't follow this pattern, such as machine-to-machine integrations or enterprises with a centralized identity provider, are addressed by the separate authorization extensions in the modelcontextprotocol/ext-auth repository.